An indie game studio has Claude write branching dialogue for side quests. Longer quests sometimes stop mid-sentence, and the studio's Python script tries to detect this by checking whether the text ends in punctuation.

Every Claude API response already says why generation stopped, in its `stop_reason` field. The value `max_tokens` means the output ran into the `max_tokens` limit set on the request. There are two remedies: raise `max_tokens`, or use streaming.

```python
if response.stop_reason == "max_tokens":
    print("Quest was cut off: increase max_tokens or use streaming")
```

Two other values are easy to confuse with a cutoff. `end_turn` means Claude finished its response naturally, even when the dialogue is shorter than expected. `stop_sequence` means the output hit a custom stop sequence. Only `max_tokens` points at the limit, so the punctuation test can be deleted.